**Worked example: matching an advertiser's task list to the Pinterest Ads by Markifact plugin**

Suppose a shop owner advertises on Pinterest and would like to handle that work in Claude. In the Claude marketplace she finds Pinterest Ads by Markifact, a plugin for creating, managing and reporting on Pinterest Ads in Claude. Its listing attributes the capabilities to a component named Markifact's Pinterest Ads MCP. She compares four tasks against what that listing claims.

1. *Start a campaign with two ad groups.* This is covered, since the listing says the Pinterest Ads MCP builds both campaigns and ad groups.
2. *Make one video ad and one carousel ad.* Both formats appear in the listing, which names image, video and carousel ads as the kinds it builds.
3. *Raise a budget and update the keywords.* Budgets and keywords are two of the four things the listing says it manages. The other two are audiences and promotions.
4. *Get a report afterward.* Pulling reports is also among the listed functions.

Tasks 1 through 3 alter her advertising, so a condition applies to them. The listing states, "Every change waits for your approval." Going by that statement, the campaign, the two ad groups, the two ads, the higher budget and the updated keywords would each wait until she approves them. If she later wanted an audience or a promotion changed, the same condition would apply.